**Newbie question: what is `kms:ViaService` doing in the EFS bucket template?**

It restricts how a role may use the bucket's KMS key. In the CloudFormation template for an Enterprise Frontier Safeguards (EFS) customer-held Amazon S3 bucket, the verify, transcripts and review roles each have this statement:

```yaml
- Sid: EncryptAndDecryptThroughS3
  Effect: Allow
  Action: ["kms:GenerateDataKey", "kms:Decrypt"]
  Resource: {"Fn::GetAtt": [RetentionKey, Arn]}
  Condition:
    StringEquals:
      kms:ViaService: {"Fn::Sub": "s3.${AWS::Region}.${AWS::URLSuffix}"}
```

`RetentionKey` is the key that encrypts the bucket. The condition allows `kms:GenerateDataKey` and `kms:Decrypt` only when the request comes through S3 in the stack's own region. The verify role additionally has `kms:DescribeKey`, in a separate statement without this condition.